**`--nested-model-access` on the self-hosted runner**

`--nested-model-access` is an option of the Claude Code self-hosted runner that received a breaking change in version 2.1.348, released December 15, 2026. The option went back to working as it had in version 2.1.346. In practice, that meant no nested model access in two setups: under server-managed settings, and under Anthropic-managed git.